At a shipbuilder, one agent audits parts inventories on Claude Mythos 5 and a newer one runs on Claude Mythos 5.1. A developer copied the same snippet into both so that Claude Opus 5.5 would offer a plan mid-task. Only the older agent's requests succeed.

The snippet defines the advisor tool, in beta on the Messages API (header `advisor-tool-2026-03-01`):

```json
{"type": "advisor_20260301", "name": "advisor", "model": "claude-opus-5-5"}
```

Whether an advisor is valid depends on the executor, the model in the top-level `model` field. Claude Fable 5 and Mythos 5 executors accept `claude-opus-5-6`, `claude-opus-5-5` and `claude-opus-5`, along with Mythos and Fable 5.2, 5.1 and 5. Fable and Mythos executors at 5.1 and 5.2 take no Opus advisor, so the Mythos 5.1 agent receives a `400 invalid_request_error`. Its fix is a Mythos or Fable advisor at version 5.1 or 5.2, such as `claude-mythos-5-1`.